**Limiting each allowlisted model ID to one version in Claude Code**

By default, listing `claude-opus-5` also lets in follow-on releases such as Opus 5.5. To have every model ID in the allowlist stand for its named version and nothing later, an admin gives the managed key `availableModelsMatch` the value `"exact"` (Claude Code v2.1.283 or later):

```json
{
  "availableModels": ["claude-opus-5", "claude-sonnet-5"],
  "availableModelsMatch": "exact"
}
```

The Default option in `/model` feels this stricter matching on one condition: the managed `availableModels` list must name a model or family.